Three seconds is the timeout that the Zoom plugin for Claude recommends as a fallback when a Zoom App's configuration call never returns, which happens if the SDK is not initialized. The same call has two other failure modes. Opened in an ordinary browser rather than the Zoom client, the app gets a thrown error, which is expected and should be caught with try/catch so that a browser fallback UI can appear. When it fails within Zoom itself, mismatched capabilities and scopes are the thing to check. The call in question is the Zoom Apps SDK's `config()`, written as `await zoomSdk.config({...})`.